An engineer named Tomas is leaving a fintech company on Friday. He set up vulnerability scanning for the payments repositories and kept that project private. The IT administrator removing his account wonders who will end up with it.

Claude Security, in beta for Claude Enterprise plans, reassigns ownership. When a project's owner is removed from the organization, the project goes to someone with the Full role on it, the role that manages findings, settings, and access. If nobody holds Full, it goes to the organization's Primary Owner or an Owner, even if the project was private.

The new owner can see the project's findings, including those for repositories they can't access on GitHub. Tomas can give his successor the Full role through "Share" before leaving. One exception applies: a paused project keeps its old owner until scanning resumes or someone with "Manage all projects" transfers it.